# Version note: two Claude Code plugin fixes that depend on `claude update`

Two plugin repairs in Claude Code work only from a certain version onward.

| Repair | Version needed | Why |
|---|---|---|
| Second uninstall on Windows | v2.1.295 or later | Earlier versions fail on the second run |
| Clearing `Version: unknown` on a git-sourced plugin | v2.1.302 or later | These versions clone in a format the commit can be read from |

## The repeated uninstall

On Windows, a plugin can remain listed after an uninstall at project or local scope, because a second install record exists under another spelling of the project path. Running the identical command again, from the same folder and with the same `--scope`, removes that record:

```shell
claude plugin uninstall <name>@<marketplace> --scope project
claude plugin list --json
```

The second command confirms that the row is gone. Before v2.1.295, the repeated uninstall stops with `Plugin "<name>" is not installed in project scope`, so update first on those versions.

## The unknown version

Updating Claude Code is only the first of four steps here. The marketplace copy, which holds the commit for plugins inside the marketplace repository, needs refreshing next. Then the plugin update rewrites the recorded version, and the listing lets you check it:

```shell
claude update
claude plugin marketplace update my-marketplace
claude plugin update formatter@my-marketplace
claude plugin list
```

A repaired `Version:` line carries a value such as a 12-character commit ID. Since `claude plugin update` handles one scope's block at a time, a block left at `unknown` needs a rerun with its own `Scope:` value, for example `--scope project`, run from that project's folder.